Near the end of a project, a researcher may hold data that answers something, though not the original question, and may struggle with interpretation, framing or application. The suggested shift is to drop "This doesn't answer my question" and ask "What interesting question does this answer?" In Anthropic's Bio-Research plugin, the scientific-problem-selection skill lists this as the third of its Problem Inversion Strategies, under the name Answer Seeking Question.